The v0 MCP server, Vercel's official MCP server for its AI app builder v0, is listed in the Claude marketplace with eight tools. In the order given there, they are:

```
createChat
getChat
getPreview
import-claude-design-from-url
listChats
listMessages
resolveTask
sendChatMessage
```

Seven of these names are written in camelCase, while `import-claude-design-from-url` is the only one written with hyphens.